"Won't the allowance vanish faster with every step?" asks an engineer whose school-timetabling agent calls a room-availability tool again and again. Each request to `claude-sonnet-5-6` repeats the entire conversation, so the twentieth request is far larger than the first.

With a task budget on the Claude API, the growing payload does not speed up the countdown. The budget is an advisory number of tokens for one agentic loop, and it decrements only by what is new. Two things qualify as new: tokens Claude generates, and content Claude has not seen before, such as the latest room-availability result. Messages resent from earlier in the loop were counted once already.

The engineer can therefore size the budget by the work itself and set, for example, `"task_budget": {"type": "tokens", "total": 100000}` in `output_config`. Task budgets are in beta and need the `task-budgets-2026-03-13` header.